Chance movement in an eval score is invisible from a single run of each task, so the unchanged system is run two or three times per task. Since the results folder lasts longer than the session that produced it, a note beside it lists the model, the commit, the arguments, and when the run started and ended. Anthropic's single-agent-loop-kit skill names this run variant `baseline`.